# Troubleshooting Claude Code behind a gateway: response-side faults

Claude Code relies on four response headers from an LLM gateway: `content-type`, `retry-after`, `x-should-retry` and the `anthropic-ratelimit-unified-*` family. It reads them to detect stalled streams, to decide whether and when to retry, and to display usage limits. When the gateway alters them, symptoms such as these follow.

**Requests in the Amazon Bedrock format fail.** Check `content-type`. Amazon Bedrock-format responses need `application/vnd.amazon.eventstream`, unmodified, and any other type fails the request. Streamed responses in the Anthropic Messages format use a different value, `text/event-stream`.

**An error shows immediately with no automatic retries.** Inspect `retry-after`. Outside `CLAUDE_CODE_RETRY_WATCHDOG` sessions, a value above 60 ends the retries and surfaces the error at once. Otherwise Claude Code waits at least the stated time before its next automatic retry. Confirm as well that the gateway sends integer seconds, not an HTTP date.

**Developers signed in with claude.ai see no usage against their plan limits.** Claude Code takes that information from the `anthropic-ratelimit-unified-*` headers on successful responses. Forward the upstream's values unchanged on every response, not only on errors. The same headers matter on a `429`, where they let Claude Code distinguish a plan limit or spend cap from a temporary throttle.

**Claude Code doesn't recover after the upstream rejects a capability.** Look at what the gateway does to error bodies. Claude Code's capability-rejection recovery works by matching the upstream's error wording, so error response bodies have to be forwarded unmodified.